**Rounds of tuning that ship nothing**

An improvement loop on a Claude-powered app can spend many rounds "improving" a measurement artifact. This happens when the thing being edited is disconnected from what the eval runs, or when the summary score is aggregated wrongly. Two proofs, completed ahead of any change, prevent it: show that the mechanism is connected, and rebuild the headline figure from raw results for each case. Starting without them is called climbing on an untrustworthy eval.